The fsi-strip-profile skill, from the investment-banking plugin in Anthropic's anthropics/financial-services repository, says the first page of a strip profile (a company profile for pitch books) must pass a "30-second comprehension test" for a busy executive. That page carries a title in the form "Company Name (Ticker)" at x=0.3, y=0.2, w=9.4, h=0.35, measured in inches. Below it sits a four-quadrant layout running from y=0.6 to y=7.2. The skill's PptxGenJS example for the title is:

```javascript
slide.addText('Tesla, Inc. (TSLA)', { x: 0.3, y: 0.2, w: 9.4, h: 0.35, fontSize: 18, bold: true });
```